For AI-related work, one Claude marketplace plugin lists two tools, `discover_ai_citations` and `inspect_ai_visibility`. For competitor and backlink work it lists, among others, `inspect_backlinks`, `compare_backlink_gap`, `compare_keyword_coverage` and `discover_competitors`. These names come from the tool list of OpenRush, whose listing says that Claude can use the connection to find a user's competitors and keyword gaps.